**Controlling Claude Code from claude.ai or the Claude app**

A user who wants to drive Claude Code from the Claude app or claude.ai, with no interactive session in the local terminal, can start a Remote Control server in server mode. Stopping that server later doesn't rule out returning to the work, since the sessions it served can be brought back. The command that starts it is `claude remote-control` (shortened to `claude rc`), for example `claude remote-control --name "My Project"`.